A customer-held bucket in Enterprise Frontier Safeguards (EFS) contains data that the customer's team can read and data that it can't. Sealed Safety Data is the unreadable part: it holds, encrypted, the prompts and instructions that the platform (the business serving the customer with Claude) includes in that customer's traffic. Transcripts, which are readable copies of prompts and responses, and Safety Cases are open to the team. Both show part of the platform's text, so encryption of the sealed data does not hide all of it.